**Q: New hires open Claude Desktop and get asked what kind of work they do, and then a task starts. Which setting disables that in our third-party (3P) deployment?**

None does. Claude Desktop v20.3155.1 (2026-12-24) added this first-run question to 3P deployments, and the release stated that no setting turns it off. People see the question about their kind of work when they open Claude for the first time on a computer.

The task that follows depends on what you configured. If you set up a connector, a plugin, or a marketplace as the administrator, a guided setup runs as the person's first task. That guided setup uses tokens at your model provider, so expect some usage there when people first open the app on a computer.